A progress view that should fill in a tool's arguments while Claude writes them can stay blank and then fill all at once, even though the Claude API request is streamed. The cause is buffering: for a tool defined without eager input streaming, the API holds back each parameter of the tool input and releases the `input_json_delta` events in one burst at the end. The tool setting that avoids this is `eager_input_streaming: true`, which applies in the TypeScript SDK to tools used with the beta tool runner's `stream: true`.